**I know not to write "I can help…" in an Agent Skill description. Addressing the user with "You can use this to…" is the right fix, isn't it?**

It isn't. Second person should be avoided just like first person; always write the `description` in third person. The text is injected into Claude's system prompt, and an inconsistent point of view there can cause problems with Skill discovery. For an Excel Skill, the comparison looks like this:

- Good: "Processes Excel files and generates reports"
- Avoid: "You can use this to process Excel files"
- Avoid: "I can help you process Excel files"

After the capability statement, add when the Skill should be used.